A request that ran without reasoning on Claude Opus 5 at `high` effort or lower fails with a 400 error once the model becomes Claude Fable 5.2, and changing the effort level does not clear it. The newer model keeps adaptive thinking on at all times. Lower effort levels are the way to hold down token spend there. The field to remove from the request is:

```text
thinking: {type: "disabled"}
```